Kwame manages a warehouse and uses Claude for very different jobs. One moment he needs a one-line reminder reworded for the loading crew, and the next he is working through a reorganization of three storage aisles. He has been adding "think harder" or "keep it quick" to his messages and wonders whether there is a proper control for this.

The Claude apps give users two choices here. Kwame can choose how much effort Claude puts into each response, and he can choose whether Claude uses extended thinking. He can therefore set these differently for the crew reminder and for the aisle plan. The Claude Help Center covers the steps in its article on changing the model, effort, and thinking settings, at support.claude.com/en/articles/8664678. These two choices come in addition to the model selector, which switches between available models.